"Hand-rolled JWT verification is where security bugs live," warns the claude-for-msft-365-install plugin's bootstrap command, which guides admins in building the per-user config endpoint for the Claude for Office add-in. It recommends an existing library instead. .NET handlers can use `Microsoft.IdentityModel.Tokens`, Python handlers `PyJWT` with `cryptography`, and Node handlers `jose`. Whichever is chosen, checking the Entra token's signature depends on the keys at `https://login.microsoftonline.com/<TENANT_ID>/discovery/v2.0/keys`, which is Microsoft's JWKS.